An outsourced bookkeeper serves two crypto clients. One tracks holdings per asset across the whole organization, and the other tracks them per wallet. He needs to know which balance account each holding should land in.

The TRES Finance plugin for Claude Code handles this in Step 4 of its `tres-erp-rule-suggestions` skill, where Claude confirms the inventory strategy determined earlier from the cost basis mode. The conversation depends on that mode:

- In **by_asset** mode, Claude walks through the asset classes, groups similar assets, and asks which inventory account each one maps to.
- In **by_wallet** mode, Claude walks through the wallets, groups them by purpose, and asks which inventory account each one maps to.

For the first client the bookkeeper answers asset by asset, and for the second he answers wallet by wallet. No ERP rules are proposed until these answers are settled.